Custom Skills that a user uploads to Claude aren't visible to colleagues until that user shares them. A custom Skill is a folder of instructions, scripts, and resources that a person or organization creates for a specialized workflow, such as structuring meeting notes in a specific format. Uploading one adds it to the uploader's Skills list under Customize > Skills, but the upload alone does not show it to coworkers.